Rafael handles releases for an online bookshop. His deployment step needs to know that it is targeting staging, which address to call, and that debugging is on, and he wants to pass those values to the AI coding tool that runs in CI.

In the Claude Code Base Action, custom environment variables travel through the `settings` input. That input takes JSON, and the variables go inside an `"env"` object as name and value pairs. The README shows this example:

```yaml
- name: Run Claude Code with custom environment variables
  uses: anthropics/claude-code-base-action@beta
  with:
    prompt: "Deploy to staging environment"
    settings: |
      {
        "env": {
          "ENVIRONMENT": "staging",
          "API_URL": "https://api-staging.example.com",
          "DEBUG": "true"
        }
      }
    claude_args: '--allowedTools "Bash(git:*),Read,Glob,Grep"'
    anthropic_api_key: ${{ secrets.ANTHROPIC_API_KEY }}
```

Every value in the example is a quoted string, including `"true"`. Rafael swaps in his own address for `API_URL`.